Server-side failures from the Claude API can be handled by individual status or as a group. A request that times out while processing with status 504 is `AnthropicGatewayTimeoutException` in the C# SDK and `GatewayTimeoutError` in the Python and TypeScript SDKs. A 529 overload is `AnthropicOverloadedException` in C# and `OverloadedError` in the other two. For one handler spanning 500, 504, 529, and every other 5xx, use `Anthropic5xxException` in C# or `InternalServerError` in Python and TypeScript.